**I've always treated Claude's first response as final. Is there any accuracy benefit to sending it back for another pass?**

There is. The technique is called iterative refinement: you take Claude's output and use it as the input for a follow-up prompt that asks Claude to verify or expand on its previous statements. Doing so can catch and correct inconsistencies. After Claude summarizes a market report, for example, you could send the summary back and ask it to verify each statement, or to expand on one that seems doubtful. Iterative refinement is among the advanced ways to reduce hallucinations, which are outputs that are factually incorrect or inconsistent with the given context. Another pass lowers the risk without removing it, so critical information still needs validation.